An on-call developer at a logistics company gets paged when a nightly job fetching Zoom phone data fails, and the old code left no clue about which request broke or why. The Zoom plugin's Phone API Service Pattern example, in Anthropic's knowledge-work-plugins repository, treats authentication and failures the same way in both of its service functions, `getCallHistory` and `getCallElement`. Each sends the OAuth access token as a bearer token:

```javascript
headers: { Authorization: `Bearer ${accessToken}` },
```

Each then checks `res.ok` and, when it is false, throws an error carrying the HTTP status. The two messages differ by endpoint:

```javascript
if (!res.ok) throw new Error(`call_history failed: ${res.status}`);
if (!res.ok) throw new Error(`call_element failed: ${res.status}`);
```

The first line belongs to `getCallHistory` and the second to `getCallElement`, so the message shows the developer both the failing request and its status code.